To print the finished text of a very long reply from `claude-sonnet-5` in Python, let the Anthropic SDK consume the stream and then pick the first text block out of the result. No loop over stream events is written:

```python
client = anthropic.Anthropic()

with client.messages.stream(
    max_tokens=128000,
    messages=[{"role": "user", "content": "Write a detailed analysis..."}],
    model="claude-sonnet-5",
) as stream:
    message = stream.get_final_message()

print(next(block.text for block in message.content if block.type == "text"))
```

The call that delivers the full Claude API `Message` object, matching a non-streaming result, is `stream.get_final_message()`.